**Q: Ruby syntax question. I have a step called "summarize issues" that sends a session event through the Anthropic SDK. How do I make that call a child of my own OpenTelemetry span?**

Wrap the call in an `in_span` block on your OpenTelemetry tracer, naming the span after your step:

```ruby
tracer.in_span("summarize_issues") do
  # ... send the session event ...
end
```

Inside the block, send the event with the Anthropic Ruby SDK method `client.beta.sessions.events.send_`, which is in the client's `beta` namespace. Because the call is made within your block, the `summarize_issues` span contains the SDK span for that call, and the SDK span contains the Claude API span.